**`remoteFileDownloads` in a bootstrap response**

`remoteFileDownloads` belongs inside the `codeSurface` object when a bootstrap server delivers it to Claude Desktop. The key chooses which files users can download from an SSH host or from a Code session in WSL, accepts `limited`, `all`, or `none`, and needs Claude Desktop 5.1231.0 or later. This fragment of a bootstrap response shows the placement:

```json
{
  "codeSurface": {
    "remoteFileDownloads": "limited"
  }
}
```